The `OfString` field of `anthropic.MessageCreateParamsContainerUnion` sends an earlier container id back to the Messages API. A Go program with no Agent Skills uses it in two situations: to keep code execution files across requests, and to continue after a `pause_turn`. In the Anthropic Go SDK it is non-beta. Since `response.Container.ID` is `""` when a response has no container, check it first:

```go
if response.Container.ID != "" {
    next.Container = anthropic.MessageCreateParamsContainerUnion{
        OfString: anthropic.String(response.Container.ID),
    }
}
```

Requests that load skills put the id in `OfContainers` instead.